It would be a mistake to assume that every caching change in a Claude API application comes free. Some cache-related ways of reducing latency put extra dollars on each task, so the price has to be known and compared with current cost per task before they are timed. Three such options fall in this paid group: pre-warming, choosing a longer cache duration, and using keep-alives. As with any latency change, none counts as a win until an eval shows quality held and a measurement shows the wait fell.